**Q: Who controls access to Claude when it's used on a cloud platform?**

Your cloud account does. On a cloud platform, the account's own access controls, such as identity and access management (IAM), determine who can use Claude. To let an engineer in or shut one out, change what that cloud account permits.

This differs from a Claude Console organization, the kind of organization for building with the Claude API, where each member has an organization role and a role in each workspace they can use. For the specifics of your provider, read Anthropic's page for that platform. Those pages are listed under "Claude API versus cloud platforms" on the API overview page.